# Cut-off responses in Claude Code: who continues, and when the notice appears

A streaming request in Claude Code can fail after Claude has already finished a block of text or a tool call. Sending the request again could run the same tool calls twice, so Claude Code keeps the completed output and appends a notice such as `API Error: Connection lost mid-response. The response above may be incomplete.`

Two kinds of work get extra chances before that notice shows. The first is the main conversation of a non-interactive session, a group that covers `-p` runs, Agent SDK runs and cloud sessions. If the cut-off response there holds text and no tool calls, the turn carries on from the partial output. The second is a subagent, in an interactive session or a non-interactive one: given a cut-off response with text and no tool calls, Claude Code prompts the subagent to continue. In both cases the notice appears only after the continuations are used up, and for a subagent it becomes the last message. Older versions gave up at the first cut-off: before v2.1.246 for non-interactive turns, and before v2.1.257 for subagents.

Where you read the notice in a `-p` run depends on the output format. Default text output prints the last block of text that Claude Code still holds from earlier in the turn, then the message. If nothing is held, for instance because mid-turn compaction cleared that text, the message prints alone. Before v2.1.219, text output showed only the message and dropped the response already produced. With `--output-format json` or `stream-json`, the message is in the `result` field.

Recovery takes one word. Reply `continue` in an interactive session. For a `-p` run, wait for a stable connection, resume the session, and send `continue`.